One function or two? A developer writing a shared client library for a shipping-container lessor wonders how to wrap the call that lists employees' claude.ai chats. Two is the better fit, because the Compliance API chat list (`GET /v1/compliance/apps/chats`, Claude Enterprise organizations only) behaves differently depending on whether `user_ids[]` is sent.

Without `user_ids[]`, which is the default, the query is organization-wide and includes every chat that the Compliance Access Key covers. It sorts by `created_at` or `updated_at` and moves forward only, since `before_id` is not supported. The `project_ids[]` filter is unavailable there.

With 1–10 `user_ids[]` values, the query is user-filtered. It always sorts by `created_at`, it pages in either direction through `after_id` and `before_id`, and it is the only form that accepts `project_ids[]`. Separate functions let each signature expose just the options that its form allows.